**Understanding how Claude models are named and versioned**

One Claude model can go by different strings on different platforms: Claude Mythos 5.1 is `global.anthropic.claude-mythos-5-1` on Amazon Bedrock (bedrock-runtime) but `claude-mythos-5-1` on the Claude API. Besides these model IDs, Claude naming and versioning also involves aliases and pinned snapshots. When the question is how an ID, an alias or a pinned snapshot works, Anthropic's explanation is on the Claude Platform page titled "Model IDs and versioning", found at https://platform.claude.com/docs/en/about-claude/models/model-ids-and-versions.